To save effort, a fundraising tool for charities attaches spreadsheet support on some turns and adds slide support only when a user mentions a deck. Its developer sees that reuse of the prompt's opening part fails whenever that switch happens.

The cause is how Agent Skills (packaged instructions and scripts listed in the Messages API `container` parameter) interact with prompt caching on the Claude API. Skills are rendered into the system prompt in a fixed order, so the list is part of the cacheable prefix. Sending an identical list yields a cache hit. Moving from `[xlsx]` to `[xlsx, pptx]` alters the prefix and yields a miss.

The fix is one consistent list, in the same order, on every request. In Python:

```python
container = {
    "skills": [
        {"type": "anthropic", "skill_id": "xlsx", "version": "latest"},
        {"type": "anthropic", "skill_id": "pptx", "version": "latest"},
    ]
}
```

Skills the tool never uses should still be left out, since unused Skills impact performance.